# Fetched keys and supplied keys

Every JWT presented to the Claude API's token endpoint, `POST /v1/oauth/token`, under Workload Identity Federation (WIF) has its signature verified with the issuer's public keys. Those keys are published as a JWKS (JSON Web Key Set), and the `jwks.type` setting on the registered issuer decides how they reach Anthropic.

Two modes have Anthropic retrieve the keys. With `discovery`, it requests the OIDC discovery document, reads `jwks_uri` from it, and downloads the JWKS from that address. With `explicit_url`, it downloads only the JWKS at the configured `url`. The third mode, `inline`, involves no outbound request: the keys are stored in the issuer configuration.

```json
{ "type": "inline", "keys": [...] }
```

Here `keys` holds the array of JWK objects copied out of the JWKS document, without the object that wraps it. The `issuer_url` of such an issuer serves only for comparison with the token's `iss` claim. Because nothing has to be reachable, `inline` suits air-gapped environments and self-managed Kubernetes clusters with a cluster-internal issuer URL. It also suits teams that want explicit control over key rotation.

The difference matters most when the identity provider changes its signing key. In the two fetching modes Anthropic caches the JWKS, so tokens signed with a newly published key might fail with a signature error for up to 1 minute while the cache refreshes. An `inline` issuer has no automatic refresh. After the provider rotates, all exchanges fail signature verification until someone updates the issuer configuration with the new JWKS.